**Q: Checking my reading of stream accumulation in the Claude SDKs: if a `message_delta` leaves a key out, the earlier value survives, but an empty list overwrites it?**

A: That reading is right. The Claude SDKs' shared rules, in the anthropic-sdk-rust CLAUDE.md, say an accumulator applies a `message_delta` field only when it is present. An omitted key keeps the earlier value. A present key replaces it, even when the new value is an empty list. One case gets special handling: a `null` usage counter counts as omitted, so the earlier count stays in place.